Users who keep their behavior analytics and experimentation data in Amplitude, and who want to search it, access it and draw insights from it inside an AI workflow, have an option in the Claude marketplace on claude.com. The listing there links AI workflows with Amplitude's platform and carries an "Add to Claude" button. It appears under the name Amplitude and is the Amplitude connector.